"Owner estimate, not projected from YTD" is the label Claude puts on a full-year profit figure that came from the business owner's own judgment instead of from year-to-date (YTD) books. It is needed when income is seasonal, since a straight-line projection presumes the remaining months resemble those already banked. Claude finds out by asking, a single time, whether the year runs evenly. The procedure belongs to the tax-season-organizer skill in Anthropic's Small Business plugin.